**I assumed Claude would move from wide shots to close-ups on its own when the QuickDesign skill builds a multi-part Seedance video. Doesn't it?**

It is told not to. The QuickDesign skill in anthropics/claude-plugins-community instructs Claude to use a cinematic framing progression only on explicit opt-in and not to apply it silently. Requests that count include "cinematic angle changes", "alternate angles each segment" and "cut to close-up at the punchline". After such a request, the first frames can progress like this:

```
Seg 1 first frame: "Wide medium shot framing chest-up, environment visible"
Seg 2 first frame: "Medium close-up framing shoulders to top of head"
Seg 3 first frame: "Close-up framing face only, eyes and mouth dominant"
```

Without one, the default for documentary or casual UGC is the same framing in every segment.